Ingrid, a support engineer at a dental group, has a text-message opt-in rule set up in Zoom and needs to see which phone numbers are attached to it, add a new clinic's line and detach a retired one.

In the Zoom Number Management API, that rule is an SMS consent policy, and one path manages its phone numbers. The Zoom plugin in Anthropic's `anthropics/knowledge-work-plugins` repository lists three methods on it:

```
GET    /number_management/sms_consent/{consentId}/phone_numbers  ListConsentPhoneNumbers
POST   /number_management/sms_consent/{consentId}/phone_numbers  AssignPhoneNumbersToConsent
DELETE /number_management/sms_consent/{consentId}/phone_numbers  UnassignPhoneNumbersFromConsent
```

Ingrid puts the policy's ID in place of `{consentId}`. GET lists the numbers assigned to the policy, POST assigns numbers and DELETE unassigns them. Deleting policies themselves is a different operation, `DeleteSMSConsents`, at `/number_management/sms_consent`. Requests go to the base URL `https://api.zoom.us/v2`.